A podcast host records guest conversations through a meeting embedded on his site. He wants a warning when a guest's connection turns poor, and he wants to know who is talking at any moment.

Client View of the Zoom Meeting SDK for Web provides an event for each need, as documented in the `zoom-meeting-sdk-web` skill of Anthropic's knowledge-work-plugins repository. `onNetworkQualityChange` delivers an object shaped `{level, userId, type: 'uplink'}`, where the level runs from 0 to 5. Levels 0-1 are bad, 2 is normal and 3-5 are good, so a check for 1 or lower catches bad connections. `onActiveSpeaker` delivers an array of `{userId, userName}` objects.

```javascript
ZoomMtg.inMeetingServiceListener('onNetworkQualityChange', (data) => {
  if (data.level <= 1) {
    console.warn('Poor network quality');
  }
});

ZoomMtg.inMeetingServiceListener('onActiveSpeaker', (data) => {
  console.log('Active speaker:', data);
});
```